**Can I make Claude Code more suspicious of inline `-c` shell scripts, even ones that don't mention rm? I'd put it in my settings.json env block.**

You can, but not through the settings file. Setting `CLAUDE_CODE_STRICT_INLINE_SHELL_RM_PROMPT` to `1` makes Claude Code flag more of the `-c` scripts it is unable to check, including scripts that name neither `rm` nor `rmdir`. It has to be set in the environment that launches Claude Code, not in a settings `env` block:

```bash
export CLAUDE_CODE_STRICT_INLINE_SHELL_RM_PROMPT=1
claude
```

Two other conditions apply. The variable has no effect when `CLAUDE_CODE_DISABLE_INLINE_SHELL_RM_PROMPT` is `1`, so make sure that one isn't set to `1`. It also needs Claude Code v2.1.299 or later.